Oskar is a solo developer with a working meditation app for a headset, but its settings screen is a patchwork of hand-made buttons and pop-ups. He writes in Jetpack Compose and would prefer ready-made components that share one design.

The MetaVrx UI Set is a Jetpack Compose component library and design system, and the Meta VR plugin in the Claude marketplace has a skill devoted to it. That skill, hz-metavrx-ui-set, builds app UI for Meta VR and Horizon OS with the library. Since Oskar already uses Compose, the library matches his framework.

Topics named in the skill's description include `UiSetTheme`, buttons, cards, controls, dialogs, dropdowns and inputs. Buttons and dialogs correspond to the pieces he built by hand. He clicks "Add to Claude" on the Meta VR plugin's listing to install it.